**When the pricier model is cheaper per task**

Per-token price and per-task cost can point in opposite directions. If a multi-step task pushes a smaller model near the edge of its ability, it uses up iterations getting there, and a model that needs fewer steps may end up costing less overall. Some tasks stay out of the smaller model's reach even at the top effort settings. This case for choosing a larger Claude model on hard Claude Code work appears in Lydia Hallie's article dated July 7, 2026.